More tests, not fewer, was how one voice AI company responded to cheap code generation with Claude. The reason given in Anthropic's case study was that validating code had become the limiting step. Engineers' work moved accordingly, toward defining behavior and reviewing results and away from writing the code themselves. The company described in that account is Deepgram.